Turning the findings of user interviews into actionable insights is research synthesis, and the Claude Marketplace lists a plugin that can be used for it. The plugin is Design. Under the heading Research Synthesis, its page gives the example request "Synthesize findings from our last 5 user interviews into actionable insights".